**New here! What's the safe way to print just the answer from an adaptive thinking response in Python?**

Loop over the content blocks and check each one's type. With adaptive thinking on the Claude API (`thinking.type` set to `"adaptive"`, on a model such as Claude Sonnet 4.6), Claude thinks only when the request calls for it. A given response might contain a thinking block or might have none.

```python
for block in response.content:
    if block.type == "text":
        print(block.text)
```

Here `response` is the result of `client.messages.create(...)`. The loop prints the text blocks and works whether thinking is present or absent. Older code written for extended thinking, the `budget_tokens` mode, may assume that every response includes thinking, and that assumption has to be removed during migration.